The developer of a bookkeeping tool keeps one catch-all log for failures in her "connect your Claude account" flow, and she can't tell which service produced which entry or whether a failed attempt left anything behind.

Claude Platform OAuth linked billing, a beta feature on the Claude API, splits its errors by stage. While a customer is linking, errors come from `auth.claude.com`. While a customer is being billed, errors come from the Claude API.

Linking errors such as `access_denied` and `user_profile_already_linked` arrive on the app's redirect URI or from the code exchange, so those are the two places where she should handle them. When one arrives, no connection is made. A connection is the record that ties a customer's Claude organization to one of the app's user profiles, so her tool should treat that attempt as not linked.